Sofia's support bot used to carry on with an unfinished reply by sending the conversation back. After a teammate turned on `resumption` in the request, that approach started failing with HTTP 400.

The response body of the beta Claude Messages API gives `resumption_token_required` in `error.details.error_code`. With `resumption` enabled, only a token can continue the response, and her request had none.

What Sofia does next depends on the paused response. If it returned a token, she sends that token as `resumption.token`. If it has no token, she has two options: start a new turn, or disable `resumption`. She adds a branch to the bot that checks for a token first and picks one of those two paths when it is absent.